**Is cost data covered by the usage permission?**

*My understanding is that `usageAnalytics.list` unlocks all the analytics endpoints, spend included. I'm on Claude Models on Google Cloud (Anthropic managed). Correct?*

Not for spend. The cost route has its own IAM permission, `costAnalytics.list`:

```
GET /v1/organizations/analytics/cost    costAnalytics.list
```

`usageAnalytics.list` is a different permission that authorizes the usage routes, and it doesn't authorize the cost route. A caller without `costAnalytics.list` gets an HTTP 403 error from Google Cloud on that request.

Among the three predefined roles, `roles/claude.admin` (Claude Admin) is the only one that includes `costAnalytics.list`. Claude User and Claude Viewer both lack it, even though it is a read-only `list` permission. Roles are granted on the Google Cloud project.